**Q: Which advisor can I pair with Claude Fable 5.2? My captured traffic uses an older one and I need thinking-break stats for it.**

Claude Fable 5.2 returns a 400 for any advisor other than `claude-fable-5-2` or `claude-mythos-5-2`. It does the same for the `computer_20251124` tool anywhere off Amazon Bedrock. A captured request can't be converted around either rejection, so you can't measure that traffic's preserved-thinking breaks (replayed `thinking` blocks that no longer match the system prompt, tools and earlier messages) on Claude Fable 5.2. Measure it on the model it runs on today instead. That works only if the current model runs the preserved-thinking check; a model without preserved thinking has no breaks to report.